`crane copy` is one example of a digest-preserving copy tool, which is the kind of tool you need to move the Claude Enterprise MCP tunnel stack into a private registry. Copying is the middle of three steps. First, verify the release at its public addresses. Next, copy the release by digest with `crane copy` or another tool that keeps the digest. Last, point your Helm or Docker Compose deployment at the copies. The copy step recurs, because the new images have to be copied before each upgrade of the tunnel stack.